**Q: We set `disableNonessentialTelemetry` on all our devices, so it covers every user however they sign in. Correct?**

Not on its own. In Claude Desktop, `disableNonessentialTelemetry` ("Block nonessential telemetry", which blocks product-usage analytics from the app and from Claude Code) takes effect only while the app runs in third-party mode, the mode that Claude Desktop on 3P deployments use. Someone who picks Claude.ai at sign-in can leave that mode, and outside it the key does not apply.

The setting for preventing users from leaving third-party mode this way is a separate configuration key, `deploymentMode`. Look at it alongside `disableNonessentialTelemetry` (since version 1.2581.0) if the block has to hold for everyone.